**reportaproblem.apple.com for Claude for iOS refunds**

reportaproblem.apple.com is where you ask Apple to refund a subscription bought on Claude for iOS. The steps are:

1. Sign in with the Apple Account you used to purchase the subscription.
2. Tap or click "I'd like to," then choose "Request a refund."
3. Choose the reason for the request and click "Next."
4. Select your Claude subscription and click "Submit."

Apple reviews the request and notifies you of its decision, which is at its discretion. You can return to the same site any time to check the status. The request doesn't cancel the subscription.